# Pre-Launch Briefing: Shipping an App Built on the Zoom UI Toolkit

**Subject.** A web app that uses the Zoom Video SDK UI Toolkit, Zoom's ready-made video interface. The recommendations below come from the pre-built video UI guide in the Zoom plugin, kept in the partner-built folder of Anthropic's knowledge-work-plugins repository.

**Security.** Users join a session with a JWT, a signed token produced using the Video SDK Secret. The guide sets five practices around it:

1. The Video SDK Secret must never appear in frontend code.
2. The JWT is always generated on the server with that secret.
3. The token gets an appropriate expiration, typically 1-2 hours.
4. The user's identity is validated before a token is issued.
5. Production deployments run over HTTPS.

**Production checklist.** Before release, the guide asks teams to confirm each of these items:

- Tokens are generated on the server only.
- The component cleans up on unmount with `uitoolkit.destroy()`.
- Network problems have error handling.
- The interface shows a loading state while the JWT is being fetched.
- The app has been tested in Chrome, Firefox, Safari and Edge.
- Responsive behavior has been tested on mobile, if mobile is a target.
- HTTPS is enabled in production.
- SDK credentials live in environment variables.

**Dependency check.** The guide also lists a version constraint among its common gotchas: the toolkit requires React 18, and neither React 17 nor React 19 meets that requirement. The guide installs the peer dependency with `npm install react@18 react-dom@18`.